Permission policies on a session agent's tools carry over into a workflow run in Claude Managed Agents (beta): when the workflow defines an agent, the tools handed to it keep those policies. What gets handed over is the session agent's `tools`, its `mcp_servers` and its skills, currently the full set, though the API doesn't guarantee completeness. The model is shared with the session agent too, and the workflow writes the system prompt. This describes agents defined by a dynamic workflow; agents listed in `workflows.predefined_agents` use their own configuration.